**Zoom webhook secret: where should it be stored?**

On the server side only. The webhooks reference of the Zoom plugin, a partner-built Claude plugin in the anthropics/knowledge-work-plugins repository, gives this advice in one line: "Keep webhook secret in server-side secret storage only." The secret in question is the Secret Token from Zoom Marketplace's Event Subscriptions area, which is used for HMAC signature verification of webhook payloads. The plugin's reference lists it under the required variable `ZOOM_WEBHOOK_SECRET` and under the alias `WEBHOOK_SECRET_TOKEN`. Both names hold the same token, so the advice about server-side storage applies whichever name your project uses.